Feature or module exclusion is not available for the Zoom SDK, according to the SDK Size Optimization guide in the Zoom plugin for Claude. Zoom does not offer modular SDK downloads, and all features are compiled together, so a developer cannot remove the virtual background module, the screen sharing module or any other bundled feature. The guide quotes an August 2024 Zoom Developer Forum post that said there were "no new updates regarding reducing size of SDK".